**Q: I assumed only the person who created a Claude whiteboard could move things, and the rest of us would watch. Is that right? Also, I keep losing track of where my teammate is on the board.**

That assumption is mistaken. In Claude Whiteboards (in beta), everyone on a board works on it live, and anyone there can rearrange what's on it, whether or not they created it.

To keep up with your teammate, follow them around the board. Following shows you what they're looking at, which helps when someone is walking the group through one part of a large plan.